`.claude/hillclimb/<flow>/` gets counted twice before an eval from `/claude-api build-eval` is committed: once with `traces/`, the transcript directory, and once without it. Both counts cover files and bytes. The runner and the input files are added to the tally from wherever they live, which may be outside that directory. The two totals appear in the commit options as "N files, ~X MB" and "M files, ~Y MB", so the choice about transcripts rests on actual numbers.